The Rate Limits API, part of the Claude Admin API, has a platform restriction on its write operation: setting workspace rate limits is not available on Claude Platform on AWS. The operation in question is `POST /v1/organizations/workspaces/{workspace_id}/rate_limits/{rate_limit_id}`, which sets or clears a workspace's overrides for one rate limit group and which the Python SDK exposes as `client.organization.workspaces.rate_limits.update`.